**Q: Why does the report from the initiating-coverage skill have a chart every few paragraphs? It seemed like a lot when I read the spec.**

That density follows a principle the skill states about the genre. According to the initiating-coverage skill in Anthropic's anthropics/financial-services repository, good equity research reports are text-dense with lots of illustrating images, and it puts numbers on that view: 60-80% page coverage and 1+ chart per page. Task 5 (Report Assembly), which produces the final Word document, therefore tells Claude to create a text-dense report with charts interspersed every 200-300 words. The charts are the 25-35 files made in Task 4 (Chart Generation), placed throughout the report.